Reauthentication of autonomous sessions applies to Claude Managed Agents on Claude Platform on AWS and is one of its differences from first-party Claude Managed Agents. A session counts as autonomous while it runs without any user events, and it can do so for up to 6 hours. Past that point the session requires reauthentication before it continues. The step itself is small: the application sends any user-role event to the session.